fields.json, the file that lists the pages and form fields to fill in the pdf skill of Anthropic's anthropics/skills repository, must use a single coordinate system under the Hybrid Approach of FORMS.md. That system is PDF coordinates. Fields found by structure extraction and fields estimated visually are all expressed this way, with image-based positions converted first. The page entry carries `pdf_width` and `pdf_height`, which signal PDF coordinates:

```json
{"page_number": 1, "pdf_width": 612, "pdf_height": 792}
```